People who spend their day moving information between systems are the audience for one of Anthropic's product guides. Six roles are named as examples of such readers: recruiters, marketers, researchers, operators, PMs and analysts, with anyone else who does that kind of work also included. The document written for them is the Claude Cowork product guide, which covers the version of Claude that carries out multi-step tasks for its user.